Generating embeddings (numerical representations of a text's meaning) on Google Cloud's Vertex AI from Python begins with one install command and one import line, as shown in the Claude Academy course on Claude with Vertex AI:

```bash
pip install google-genai
```

```python
from google import genai
```

The package name uses a hyphen, `google-genai`, while the import pulls `genai` from `google`. Both refer to the Google GenAI SDK.